Before picking something to adjust, a user of the claude-for-legal AI Governance plugin from Anthropic is meant to see what the practice profile currently holds. Claude is instructed to list it in groups, each summarized in one line: integrations, workflow, impact assessment house style, AI policy commitments, vendor AI governance, the AI system inventory, the use case registry, people, risk posture, regulatory footprint and the company itself. This grouped overview is a step of the `/ai-governance-legal:customize` skill.